**Briefing: where the Migration to AWS plugin's cost figures come from**

*Subject.* Migration to AWS is a Claude marketplace plugin that compares a user's current cloud provider with Amazon Web Services (AWS). This briefing covers how it arrives at AWS cost estimates and what caveat applies to them.

*Data sources.* The plugin connects to two MCP servers for enhanced accuracy. Cost data comes in real time from the AWS Pricing server, which has an offline fallback. A separate server, AWS Knowledge, supplies service documentation, regional availability and architecture best practices.

*Where the figures are produced.* In the workflow for moving from Google Cloud Platform (GCP) to AWS, costs are handled in the Estimate phase. That phase projects monthly AWS costs and includes an analysis of return on investment (ROI). The Execute phase follows it and creates an implementation timeline with a risk register.

*What precedes the figures.* Before it produces cost estimates or architecture mappings, the plugin asks the user clarifying questions about scope, compliance and budget.

*Caveat.* The plugin's AWS pricing is based on current published pricing. Its listing warns that this pricing may vary over time, so a monthly projection reflects AWS's published prices when it was made, and those prices may later change.